**Q: Picking between the 5-minute and 1-hour prompt cache on Claude Haiku 4.5. How do the costs differ?**

The difference is in the write. Storing content in the 5-minute cache costs $1.25 per million tokens (MTok) on Claude Haiku 4.5, and storing it in the 1-hour cache costs $2 / MTok. Both sit above the model's $1 / MTok base input price. A cache read is listed at $0.10 / MTok, or 10% of that base price. As a worked case, writing one million tokens to the 1-hour cache costs $0.75 more than writing them to the 5-minute cache. These figures are specific to Claude Haiku 4.5, since the cache-read percentage varies by model.